A model-training assistant for a small robotics team reports after every epoch. By the time the next message to Claude is due, three reports are waiting: two progress lines and the closing score. The developer's code creates one block per report.

The training call uses async tools on the Messages API, where a slow call gets a `status: "running"` result first and late results afterward. A message holds one result per call, so the three outputs are joined into one `tool_result`, with a line break between texts and the `status` of the newest output:

```json
{
  "type": "tool_result",
  "tool_use_id": "toolu_04",
  "content": "Job 9: epoch 4 done.\nJob 9: epoch 5 done.\nJob 9 finished. Accuracy 0.93.",
  "status": "completed"
}
```

Had the newest output been a progress line, the block would carry `"running"`. One join is ruled out: late output is never merged into the call's first running result.